**I was looking at Browserbase's public catalog of browser skills and got curious. How was it put together, and how do they stop it from going stale?**

Browserbase generated the catalog using Claude Managed Agents with its browse CLI, authenticated through vaults, which securely store environment variables and credentials for agents. The skills in the catalog help agents navigate the web. To keep it accurate, Browserbase runs a scheduled deployment, meaning a Managed Agent run on a cron schedule, that periodically validates the catalog. Browserbase says that environment variables in vaults enabled its engineering team "to combine two major compute primitives: the agent and the browser."